**Commit `6b671ef` in anthropics/claude-cookbooks**

Commit `6b671ef` holds the last version of the `cma-mcp` code that lived in anthropics/claude-cookbooks, under `managed_agents/cma-mcp`. That code is the old form of the Managed Agents MCP server, an example for Anthropic's Claude Managed Agents that has since moved to the claude-quickstarts repository. The final cookbooks copy can be viewed at:

```
https://github.com/anthropics/claude-cookbooks/tree/6b671ef60ada2a8d3b0c07cadb424172da5135f5/managed_agents/cma-mcp
```